Mei is a product designer who makes small changes to her team's web app. Terminals make her uneasy, she wants to see each edit before accepting it, and she would like two tasks going side by side.

Claude Code Desktop fits her. It puts a graphical interface on the same engine that powers the Claude Code CLI, so she can work without a terminal. Desktop is aimed at visual review, parallel sessions, and managed setup. It includes a diff viewer for inspecting changes, an app preview, and computer use, which requires a supported plan. It does lack some CLI-only features, namely scripting and the Agent SDK.

Her teammate Raj is comfortable at a command line and simply unsure where to begin. For him the suggested first step is different: install the CLI and run it inside a project directory.